A grant-writing assistant drafts long proposals with Claude and has Resumable Messages turned on. Its developer expects that when one model is declined mid-draft, the backup will carry on from the last word, and that a draft picked up again after hitting its length cap has the same safety net.

Neither assumption holds for server-side fallback, the Claude Messages API beta that retries a refused request on another model within the same call. With Resumable Messages on, the fallback model starts the interrupted text again. The assistant's display should be ready for the text to begin anew after the `fallback` block, which marks the handover between models.

The second rule covers resumed requests. When a request resumes after `max_tokens` or after the server timeout, no fallback runs on it. The code for those requests needs its own check for a `stop_reason` of `refusal`.